The maker of a homebrewing assistant relies on prompt caching, where repeated prompt prefixes are reused to lower input token costs. Brew-day chats get long, filled with hop lookups and Claude's earlier reasoning. Before trimming anything, he wants to know what it will do to his cache hits.

The answer depends on which strategy of context editing he picks. Context editing is a Claude API beta, turned on with the header `context-management-2025-06-27`.

- **Tool result clearing** (`clear_tool_uses_20250919`) invalidates cached prompt prefixes when it clears content.
- **Thinking block clearing** (`clear_thinking_20251015`) leaves the cache intact while thinking blocks are kept. Once blocks are cleared, the cache is invalidated at the point where the clearing happens.

To remove lookups without also breaking the cache through thinking, he can keep all thinking. The thinking strategy must be listed first:

```python
context_management={
    "edits": [
        {"type": "clear_thinking_20251015", "keep": "all"},
        {"type": "clear_tool_uses_20250919"},
    ]
},
```